**A delayed retry that revokes a customer's tokens**

Imagine a background job that refreshes successfully, crashes before saving the result, and runs again two minutes later with the old credential. On a Claude Platform OAuth (beta) `billing:attribution` connection, that resend comes more than 30 seconds after the credential was replaced, so it revokes the connection's tokens, including the live access token. The cause is single use: each refresh issues a successor to the value that was sent. The job has to persist the new `refresh_token` from every refresh response.